**I'm the Owner of our Claude Enterprise organization. Where do I create an MCP tunnel, and what does my engineer need from me afterward?**

In claude.ai, go to **Organization settings > Tunnels** and click **Create tunnel**. Choose the name carefully, because it can't be changed later.

Your engineer needs two values that identify the tunnel. Copy the **Tunnel ID**, which starts with `tnl_`, and the **Domain**, which looks like `abc123.tunnel.anthropic.com`, and give both to them.

Tokens travel by a different path. Send the connect token, and the setup token if the engineer needs one, through your organization's secrets manager. All of this assumes that your organization already has access to MCP tunnels, which is requested from your Anthropic account team.